**Retrieve a Memory Version (Claude API, beta)**

Retrieve a Memory Version is a beta endpoint of the Claude API that fetches one version out of a memory store. A memory version is a single entry in a memory's history, recording one change and who made it. The call is an HTTP GET whose path names the store first and the version second:

```
GET /v1/memory_stores/{memory_store_id}/memory_versions/{memory_version_id}
```

The response is one `BetaManagedAgentsMemoryVersion` object, not a list.